While moving to a second monitoring endpoint, Sofia, a DevOps engineer at a travel agency, hopes to copy the request headers from the existing Anthropic trace export by reading them out of Terraform. The lookup gives her the header names and nothing beside them.

That is all it can return. In the Anthropic Terraform provider, the `anthropic_telemetry_destinations` data source lists telemetry destinations, the endpoints that receive traces. Each item has `header_names`, a list of strings with the names of the registered request headers. Header values are write-only and are never returned.

```hcl
data "anthropic_telemetry_destinations" "all" {}

output "headers" {
  value = data.anthropic_telemetry_destinations.all.items[*].header_names
}
```

Sofia can use this output as a checklist of which headers the existing destination has registered. The values have to come from wherever her team originally got them.